An event planner opens Cowork on Monday morning and cannot remember whether Friday's session ended with the venue chosen or the seating spreadsheet updated. He would like a routine that catches him up first and then records what matters as he goes.

The `cowork-mem` skill in the Cowork Memory plugin is designed for that two-part routine. It provides persistent memory across Cowork sessions, so context saved in one session can be recalled in a later one. Its description gives two times to use it. The first is "at the START of every session to recall what happened before." The second is throughout any session, to save important context such as decisions and file changes. For the planner, that means using `cowork-mem` when Monday's session opens, and again when he confirms a caterer or revises the spreadsheet.